The accepted issuer list in the Claude Tag gateway sample (anthropics/claude-tag-wif-gateway-sample) names the identity token issuers the gateway trusts, and it follows strict rules. Each entry must be an https URL without a trailing slash, and the `iss` claim of an incoming token must equal one of the entries exactly. For every issuer on the list, the gateway keeps a separate key set, which it fetches from that issuer's own discovery document. A malformed list stops the gateway from starting.